**Q: How fast did Cursor grow as a company?**

By co-founder Michael Truell's account, headcount went from 15 to 700 in two years. In his Q&A with Anthropic he said, "Two years ago, we were 15 people in a room, and now we're 700 people and serve over 60% of the Fortune 500." Those figures describe the AI coding company at the time of that interview. Truell placed the growth in a wider context, saying it was a great time to be working on a company because a whole new set of companies with "different business physics" had been made possible. He called the moment special and historically unprecedented.